**Review comments on a draft Claude Enterprise connector plan**

The draft under review, for connectors that give Claude access to other applications:

> 1. Add the wiki and ticket tracker. They are then live for everyone.
> 2. Wiki is read-only; leave its tool settings alone.
> 3. Tracker is read-write for all groups, approved by the rollout admin.
> 4. Claude Code networking: handle separately, later.

**Line 1.** Adding a connector opens only the organization gate. The role gate (the group's role includes the connector) and the member gate (the member has connected their own account) are separate, and Claude reaches the data only when all three are open.

**Line 2.** Name the settings. A connector's write and delete tools are each set to Always allow, Needs approval, or Blocked. The wiki is held read-only by setting those tools to Blocked.

**Line 3.** Write access lets Claude change or overwrite information as the member, so it deserves a different level of sign-off than read access. Consider asking the named data-risk owner to approve it. The scope could also be narrower. Pluto, the example company in Claude Academy's Claude Enterprise course, gave its drive and wiki to every group read-only and added the tracker read-write for Engineering, which files tickets all day, with the risk owner's sign-off. Its payments-eng group stayed read-only and was left off any connector whose data sits outside its remit.

**Line 4.** Move this into the same discussion. Claude Code's network reach, the allowed domains that the platform lead sets in its managed settings, is the connector question applied to the network.